**Checking a server job from a phone in a HIPAA organization**

Physicist Oren wants to start long jobs on a cluster and check them from his phone. He asks Sandrine, the Owner of their organization, which has HIPAA compliance enabled. She has already turned on **Members' computers** and **SSH** for Claude Science.

Two more settings remain. For SSH, Sandrine turns on **Desktop** in **Organization settings > Claude Code**. So that members can use **Add compute** and reach their SSH machines from the web or a phone, she turns on **Computer access** in **Organization settings > Capabilities**. Both settings also apply outside Claude Science.

If she later wants to stop SSH, leaving **Computer access** off isn't enough to block it in the Claude desktop app; the **SSH** setting is the one to turn off. Claude Science isn't HIPAA eligible, so Oren keeps protected health information (PHI) out.